**Q: Has Anthropic written anything about a wireless carrier using Claude for engineering?**

A: Yes. On December 17, 2026, Anthropic published "How T-Mobile uses Claude to reimagine the customer experience" on claude.com. The article appeared in the Enterprise category, with Claude Code as the featured product. It described how T-Mobile had expanded its use of Claude across its software engineering teams and how Claude was playing a growing role across the software development lifecycle. The examples included T-Mix, T-Mobile's offering for personalizing wireless plans; NexCode, its in-house AI development platform; and MIRA, its AI-powered system for investigating customer issues.